**Before we commit to a self-hosted environment for Claude Managed Agents, which session resources will it take?**

Only one type: `memory_store`. Sessions in a self-hosted environment (one whose `config` is `{"type": "self_hosted"}`) accept memory stores and reject `file` and `github_repository` resources.

Timing matters as well. A `memory_store` resource attaches when the session is created with `POST /v1/sessions`, and at no later point. The AddResource endpoint, `POST /v1/sessions/{session_id}/resources` (`client.beta.sessions.resources.add` in the Python and TypeScript SDKs), attaches only `file` and `github_repository` resources, which are the two types a self-hosted environment refuses. If your plan relies on attaching files or repositories as session resources, it won't carry over to self-hosted. Claude Managed Agents is in beta, under the header `anthropic-beta: managed-agents-2026-04-01`.